**Who to ask about access in a Claude organization**

Members of an organization on a Claude Team or Enterprise plan should take access questions to an admin, because on those two plans admins control access to Cowork. As one example, if scheduled tasks saved on a computer don't move to the cloud, an admin can check that **Scheduled tasks** is enabled, along with **Chat and Cowork unified** or **Cowork in the cloud**. Someone in a custom role needs that same access.